Jedify, a plugin in the Claude marketplace, gives users and their AI agents what its listing calls a "governed context layer" over an organization's data and knowledge. According to the listing, Jedify builds this layer by connecting five kinds of things: metrics, entities, business rules, terminology and source systems. The connected structure that results is named the Context Graph, and the listing describes it as "living."